**Why not set everything to `max` and be done with it? It's only one notch above `xhigh`.**

That notch is expensive. `max` is the top level of effort, the Claude API setting for how many tokens Claude puts into a response, and it costs much more than the levels below it. When Anthropic ran one prompt three times on Claude Opus 5.5, `xhigh` produced 655–722 output tokens and `max` produced 3,352–6,835, which is about 5–10 times as many.

Reserve `max` for routes where you have measured a gain. Run real requests at both levels, read the answers, and keep `max` only where the improvement shows up.